**`--scope` on `claude plugin marketplace add`**

The `--scope <scope>` flag tells Claude Code which settings file should hold the declaration of a plugin marketplace you are adding. It takes `user`, `project`, or `local`, and the default is `user`. Choosing `project` shares the marketplace with the project:

```bash
claude plugin marketplace add your-org/your-marketplace --scope project
```

The success line reads `Successfully added marketplace: your-marketplace (declared in project settings)`. The name shown in that line is the `name` from the marketplace's own manifest.